`claude_artifact_comment_id` and `claude_artifact_comment_thread_id` are optional identifiers on the `claude_artifact_commented` activity, which the Claude API returns from `GET /v1/compliance/activities` for comment activity on a published artifact. `claude_artifact_comment_id` is present when the activity relates to a specific comment, for example a new comment, an author's edit of one, or an existing comment sent to or withdrawn from Claude. It is absent for thread-level actions performed without a comment, such as resolve, reopen, deletion, an activation change, or a resolve by a Claude session. `claude_artifact_comment_thread_id` identifies the comment thread.